**`output_format` in the Claude Messages API (beta) is deprecated**

`output_format` is an optional body parameter of the beta `POST /v1/messages` endpoint, typed as `BetaJSONOutputFormat` or null. It holds a schema that specifies Claude's output format in responses, which belongs to the structured outputs feature. The parameter is deprecated and will be removed in a future release. Its replacement is `output_config.format`, the `format` field inside the `output_config` parameter, and requests should use that field instead.